Reading a Claude API stream's `thinking_delta` events shows how Claude's thinking was set to appear. Text confined to progress update blocks, with reasoning blocks left as empty strings, comes from `"updates"`. A single thinking title per event that has text comes from `"titles"`. Summary text, which on some models is held until the reasoning ends, comes from `"summarized"`. An empty string sent in at least one event is what `"omitted"` yields. The setting that takes these four values is the thinking `display` setting.